The OpenTelemetry tracing guide for the Claude API and Anthropic SDK is not where monitoring for Claude Code, the Agent SDK, or Cowork is explained. Each of those products has a guide of its own:

- Claude Code: [Claude Code monitoring](https://code.claude.com/docs/en/monitoring-usage)
- Agent SDK: [Agent SDK observability](https://code.claude.com/docs/en/agent-sdk/observability)
- Cowork: [Cowork activity monitoring](https://support.claude.com/en/articles/14477985-monitor-claude-cowork-activity-with-opentelemetry), which uses OpenTelemetry